The `pptx` skill is Anthropic's PowerPoint skill for Claude, a Skill that lets Claude generate presentations with charts, formatted text and multiple slides. The Claude Cookbook notebook "Claude Skills for financial applications" (published October 15, 2025, written in Python for Anthropic SDK 2.0.0 or later) selects it by passing a one-entry skills list alongside the prompt. Here `create_skills_message` is a helper function defined in the notebook, and `executive_ppt_prompt` is a string describing a 4-slide deck.

```python
ppt_response, ppt_results = create_skills_message(
    client,
    executive_ppt_prompt,
    [{"type": "anthropic", "skill_id": "pptx", "version": "latest"}],
    prefix="executive_summary_",
)
```